**When an MCP server dies during a load test**

A server that goes down partway through a load test would fill the remaining time with thousands of instant failures. The MCP Inspector prevents that by halting after 50 straight thrown calls or a full second containing only thrown calls. A server returning tool errors is still responding, so those never trigger the halt. The run keeps the exit code it would otherwise have, warns on stderr, and summarizes what finished, marked as follows:

```json
"stoppedEarly": { "reason": "consecutive_errors" }
```